Every customer-managed encryption key (CMEK) needs a marker of whom it belongs to, and that marker is normally your Anthropic organization ID. Where the ID sits depends on your key management service (KMS): it may be a key policy condition, a label, or a tag. Claude Platform on AWS is the exception. There, the key policy names your AWS account rather than the organization ID.